A developer maintaining a sports scores widget wants fresh page content on each request. His Messages API call still uses `web_fetch_20250910`, and he plans simply to add a flag that skips cached copies.

On Claude Platform, two optional parameters of the web fetch tool are tied to the tool version. `use_cache`, which controls whether cached content may be returned, needs `web_fetch_20260309` or later. `response_inclusion`, a control for agentic workflows, needs `web_fetch_20260318` or later. He has to change the `type` along with adding the flag:

```json
{
  "type": "web_fetch_20260309",
  "name": "web_fetch",
  "use_cache": false
}
```

Moving to `web_fetch_20260318` would give him both parameters. Bypassing the cache increases latency, so it suits rapidly changing sources like scores. Microsoft Foundry deployments hosted on Azure support only `web_fetch_20250910` and offer neither parameter.